**If I give `EnvironmentWorker` my own tools, are they added on top of the standard ones?**

No, your list is the whole list. `EnvironmentWorker`, the SDK helper for self-hosted Claude Managed Agents (beta), manages the toolset and the session's `AgentToolContext` automatically. Its `tools` option (Go: `ToolsFunc`) is a factory: a function that is handed that context object and returns the tools. Without a factory, you get the standard agent toolset.

With one, include every tool that the agent can call, since the worker answers no others. In Python, where `client` is an `AsyncAnthropic` client, this worker answers only the `bash` tool:

```python
from anthropic.lib.environments import EnvironmentWorker
from anthropic.lib.tools.agent_toolset import beta_bash_tool

worker = EnvironmentWorker(
    client,
    environment_id=environment_id,
    environment_key=environment_key,
    tools=lambda env: [beta_bash_tool(env)],
)
```